**Design note: several Claude panes, one Excel process**

Each workbook open in Excel has its own Claude for M365 pane, which can suggest that the workbooks are handled independently. They are not. Workbooks opened in the same instance of Excel share a single Excel process, and every pane sends its commands to that process.

*Queueing.* Office executes one step at a time. Claude submits a step and waits for it to finish, and other actions can stall while Office is occupied. Commands arrive in batches, and Office holds up to 50 command batches in its queue. Batches beyond that number cause errors. Three workbooks with three active panes all feed the same queue.

*Machine resources.* When the computer runs short of CPU or memory, the wait grows, and Excel can stall or crash. Other Office apps, such as Word and PowerPoint, run in processes of their own, but they draw on the same CPU and memory as Excel. Once the device passes 80% memory use, Office begins to monitor add-in memory.

*Practices that follow from this design.*

* Close any file you are not working in.
* When files are large, work in only one of them at a time.
* For a task in which Claude works across Office apps, ask it to finish in one app before moving to the next.
* If Excel runs out of memory while several workbooks are open, open Excel in a new instance.